Terra Powered by Manifold is the next generation of the Terra.bio platform, and the Broad Institute said it has been working closely with Manifold on it. Among its upgrades are AI agents built on Claude. In a testimonial on Anthropic's Claude for Life Science Teams page, the Broad Institute said these agents let scientists carry out tasks at an entirely new scale and efficiency and explore scientific domains in previously impossible ways.